Zero data retention (ZDR) status for strict tool use on Claude Platform is "eligible", with a qualification, and restrictions apply to Covered Models. For requests whose tools set `strict: true`, prompts and Claude's outputs are not stored. The JSON schema is the single item that gets cached, and it remains for up to 24 hours since last use. Structured outputs shares the grammar pipeline involved.